Do the MCP tunnel troubleshooting steps for Claude Enterprise apply to your tunnel? For a research preview tunnel they hold from release 3.0.0 onward, and older releases need the upgrade from research preview or help from the Anthropic account team. You can recognize one by a missing **Connect tokens** section, a **Beta** badge or **Beta token** on its page. An Owner or Primary Owner reaches that page in claude.ai through **Organization settings > Tunnels**.